The owner of a warehouse-inventory assistant built on the Claude API wants better answers but hesitates to start an automated improvement process. He worries that it will rewrite code he considers off limits, or keep running paid test rounds long after he would have quit.

The `/claude-api hillclimb` workflow leaves those choices with him. It improves an app by repeatedly running a fixed eval (a scored test), reading failures and changing the codebase. What to change, how many rounds to run and when to stop are the developer's decisions, and the workflow asks about them rather than assuming. He signs off on a plan before the loop starts, which is the minimum approval required.

Each question comes with a concrete recommended default, so he can simply say yes or choose something else. How often the workflow checks in during the loop is one of the planning questions too.